An inventory spreadsheet at a parcel-locker startup lists every container image the team runs. Adding the tunnel deployment, an engineer counts three services but only two distinct images and suspects a copy-paste slip.

The count is right. With programmatic access, the Docker Compose file for MCP tunnels on Claude Platform (research preview) defines `setup`, `cloudflared` and `mcp-proxy`. `cloudflared` uses `cloudflare/cloudflared`, while the other two share one Anthropic image; both images are pinned by SHA-256 digest. What distinguishes `setup`, the service that provisions the tunnel, is its entrypoint, command and profile:

```yaml
setup:
  image: us-docker.pkg.dev/anthropic-public-registry/images/mcp-proxy@sha256:d243d30642d39857a0579e465cb3b9bf3ae7c1141e83143bb6856777a31467a5
  entrypoint: ["/setup"]
  command:
    - init
    - --api-url=https://api.anthropic.com
    - --output=dir:/data
    - --token-version=1
  profiles: ["setup"]
```

It is invoked with `docker compose run --rm setup`. The optional sample MCP server would add `python:3.13-slim` to the spreadsheet.